The value of `store.credentials_encryption_key` is 32 random bytes in base64, and a self-hosted Claude Managed Agents server with `store.backend: postgres` uses it to encrypt the credentials in its database. The setting is environment only, as `CMA_STORE__CREDENTIALS_ENCRYPTION_KEY`, and the Docker Compose and Kubernetes installs set it. Losing your only copy of the key costs you the credentials that it encrypted. Overwriting that copy has the same result.